**Decision guide: does the Autodesk Product Help plugin fit your task?**

Autodesk Product Help is a Claude marketplace plugin, found on claude.com, for securely accessing Autodesk's help documentation. Underneath it is the Autodesk Product Help MCP Server, the interface through which AI tools reach that documentation. The cases below compare common needs with what the plugin's listing claims.

*You want to ask about Autodesk products in ordinary language.* The listing says that access through the server enables support for natural language queries, meaning questions phrased in everyday words.

*You are getting started, or helping others get started.* Faster onboarding is one of the stated benefits: in the listing's words, the server's access to help content "accelerates onboarding."

*You are building an agent that depends on Autodesk's documentation.* The listing presents the server as "a reliable foundation for intelligent agents built on authoritative Autodesk product documentation."

*You need an AI tool to find and fetch help content.* This is the server's described role. It allows AI tools to search, navigate, and retrieve trusted Autodesk help content through what the listing calls a secure interface.

*You need an AI tool to edit or add to the documentation.* The server does not match this need, because the listing describes it as read-only. Its stated actions all involve finding and reading content.

Each benefit above, including support for natural language, faster onboarding and reliability, is a claim made in the Autodesk Product Help marketplace listing.